Step 3 of the Claude Code Migration Kit, "Translate everything," starts from a kickoff prompt (`prompts/04`) that is deliberately short. By this point the rulebook, which settles each translation decision once, is effectively the prompt. The kit's instruction for this step is not to run the compiler, since it grades everything in Step 4. An exception applies when the target language's typecheck is cheap: Step 4 then dissolves into Step 3, and the typechecker runs inside each unit's loop.